Getting a student's first draft right for the local jurisdiction from the outset is the goal behind one request in the legal-clinic plugin's setup for law school clinics (anthropics/claude-for-legal). The `/draft` command needs to know how captions are formatted, what service requirements apply, and the quirks of motion practice in the local courts. Those details are taken from the filing guides and local court rules that the supervising professor hands over when running the `cold-start-interview` skill, so `/draft` can apply them later.